Of the nine parameters for creating a session in Claude Managed Agents, seven are extras. A request may leave out a display name (`title`), attached files or repos (`resources`), opening events (`initial_events`), credentials (`vault_ids`), a spend cap (`budget`), asynchronous tool calls (`async_tools`) and custom key-value pairs (`metadata`). What it cannot leave out is which agent to run and which environment to run it in, supplied as `agent` (string or object) and `environment_id` (string).

```ts
await client.beta.sessions.create({ agent: agent.id, environment_id: environmentId });
```